**`thinking_delta` with no content**

`thinking_delta` events that are empty come from the API roughly once per second while Claude Opus 5.6 is thinking during a streamed response. They give a client something to observe even though they hold no text. A client with an idle timeout should restart its timer on every event it receives, these empty ones included.